Statement auditor reviews financial statements against three criteria: consistency, completeness, and audit-readiness. It is a pre-built agent reference architecture that Anthropic has shipped for financial services work with Claude, one of ten in total and one of five in the finance and operations group. The template packages the skills, tools, and data connections its workflow needs and is open to customization by the firm.